**Why order matters: sequencing a Linked billing launch**

Several Claude Console settings for Linked billing, the Claude Platform beta that lets customers pay for Claude usage through their own organization, depend on what was done earlier. All of them require the Admin role.

**Operator before workspace.** The default workspace setting stays hidden until an operator service account, the account that bills linked customers, is saved. Then **Choose workspace** appears under it on the **Client authentication** tab. Select an unarchived workspace that counts the service account as a member, and click **Save**. **Default**, the built-in workspace, always works.

**Workspace choice before the first link.** Pick a workspace you intend to keep. Archiving it after a customer links revokes each OAuth token running in it, and there is no way to reverse the archive.

**Switch before scope request.** To receive refresh tokens, which renew customer access tokens without a new approval, turn on **Offline access** on the **Permissions** tab. That grants permission to ask. Each customer's approval request then has to ask for `billing:attribution offline_access`.

**Offline access before customers.** Anyone who linked earlier must approve again to give you a refresh token, though you don't unlink them first.

**Verification and a pause before linking.** Check that:

- the app's page shows no warning about being unable to authenticate;
- **Client authentication** lists the identity provider, **Expected audience**, operator service account and default workspace;
- **Permissions** shows `billing:attribution` on under **Billing**, and **Offline access** on if you want refresh tokens.

After the final save, give the change a few minutes to reach `auth.claude.com`.